**Where capped agent sessions run and how long their transcripts last**

A transcript from a Claude Managed Agents session stays in place until its owner deletes it, because a session is a stateful resource. Managed Agents falls outside zero data retention (ZDR) eligibility, apart from self-hosted Managed Agents under Legacy ZDR. A team that wants to cap a session's spend can do so through the Claude API, through Claude Platform on AWS, or through Claude Models on Google Cloud (Anthropic managed). On each of these, the capping feature, called session budgets, is offered in beta.